**Q: I'm just a regular person on Claude Pro, and I sometimes use Claude Code too. I saw something about a new retention policy for the Mythos-type models and got worried. Is my account changing?**

No. The consumer plans, meaning Claude Free, Pro, and Max, are unaffected by Anthropic's covered-model retention policy (the June 9, 2026 rule that keeps prompts and outputs of Mythos-class and similar designated models for 30 days). That holds across the web, desktop, and mobile apps, including Claude.ai and Claude Code.

The reason is that Anthropic already retains inputs and outputs on these consumer surfaces. The policy changes things only for organizations that had arranged zero data retention, so you have no setting to adjust.